**As an admin, how do I put every developer on the same Claude Code release channel?**

Set `autoUpdatesChannel` in managed settings, the settings your organization deploys. The key picks which release channel background auto-updates and `claude update` follow, `"stable"` or `"latest"`. It is valid in any settings file (user, project, local, or managed), but placing it in managed settings is what enforces a single channel across the organization.

```json
{
  "autoUpdatesChannel": "stable"
}
```

Watch for developers who installed through Homebrew, because those installs ignore the key and follow the channel of their cask.